Marisol runs a small catering company, and her bookings, menus and client contacts live in scattered tables. She wants a place where staff can look things up and clients can check their orders, but she has no developer. A colleague points her to Softr.

Its listing in the Claude marketplace describes Softr as an AI app builder that turns data into apps, portals and automations. The tagline on that listing reads "Build internal tools, workflows and databases all in one platform." For Marisol, that covers the three pieces she has in mind: a database for bookings, a portal on top of it, and automations around it. The listing offers a Softr connector, added with "Add to Claude," that lets Claude work in her Softr workspace.